**Q: Two things I want from Claude Code: it should remember how our project works, and it should check its own work. What do I reach for?**

On the memory side, the main tools are `CLAUDE.md` files, the `/memory` and `/dream` commands, and `@claude` in pull requests. For verification, meaning giving Claude a way to check its own output, the main tools are the Chrome extension, `/simplify` and the Desktop app. `/simplify` is a bundled skill that ships with the CLI. If you only have time for one of your two goals, pick verification: the Claude Code team ranks it as its most impactful practice. Run `/help` to see what your session has available.